**Q: Cookbook latency notebook: how do I switch between the pressure run and the budget run?**

Change the keyword argument to `run_team`, the Python function that runs the lead-and-helpers team in the Claude Cookbook notebook "Multi-agent teams under latency pressure and budgets":

```python
# Latency pressure arm
result = await run_team(QUESTION, latency_pressure=True)

# Latency budget arm, here 60 seconds
result = await run_team(QUESTION, latency_budget_seconds=60)
```

`QUESTION` is the task string for the lead agent. With `latency_pressure=True`, one time-matters sentence is added to the lead's task prompt and to every helper's brief. With `latency_budget_seconds=60`, no prompt text is added; the clock line that each agent sees carries the budget as a second number beside the elapsed time. The default model is `claude-fable-5-1`, and the effect may vary on Claude Opus 5 and earlier, where it has not been fully tested.